Consider an AWS account that has Claude Managed Agents in one region while its Terraform configuration names another region, where the account doesn't have it. On Claude Managed Agents on Amazon Bedrock, the Anthropic Terraform provider stops a read or delete with `Cannot tell whether the resource exists` and keeps the resource in state. Don't run `terraform state rm` unless the resource is in fact gone. The remedy is in the `platform = "bedrock"` provider block: verify `workspace_id` and `aws_region`, correct whichever is wrong, and rerun.